# Glossary of Service Tier Terms for the Claude API

**Service tiers.** A legacy Claude API feature with three levels of service: Priority Tier, Standard and Batch. Their purpose is to let an application balance availability, performance and predictable costs in the proportions it needs.

**Standard tier.** The tier that applies to all API requests by default. It serves everyday use cases, from a first pilot through later scaling. Availability is best-effort, because a Standard request is prioritized alongside all other requests.

**Batch tier.** The tier best matched to asynchronous workflows, meaning jobs that can wait for a result or that gain from running outside your normal capacity.

**Priority Tier.** The tier reserved for organizations that already hold a capacity commitment, which includes a number of input tokens per minute and a number of output tokens per minute for a specific model version. Commitments are no longer sold.

**Burndown rate.** The amount of Priority Tier capacity that one token uses up. The rates mirror the relative pricing of each token type, and an ordinary input or output token has a rate of 1.

**Cache read.** An input token read from the prompt cache. Its burndown rate is 0.1.

**Cache write.** An input token written to the prompt cache. The rate depends on the TTL (time to live) of the cache entry: 1.25 for a 5-minute TTL and 2.00 for a 1-hour TTL.

**US-only inference.** A request made with `inference_geo: "us"`. On Claude 4.6 and later models it is priced at 1.1x, so each input token and each output token takes 1.1 tokens from Priority Tier capacity.